**Merge or delete? Two adjacent results deep into an async call**

*Getting `each tool_use must have a single result` well after the call's first result. I assume I just delete the older duplicate?*

Not quite. The Claude Messages API raises this 400 when two results for one call have no Claude response between them, and the repair depends on the older result.

If it's a progress update (a later result sent while the call still runs), combine the pair into one block with both outputs and the newer result's `status`:

```json
{
  "type": "tool_result",
  "tool_use_id": "<id of the tool_use block>",
  "status": "completed",
  "content": "Shard 2 copied. Shard 3 copied; migration finished."
}
```

If the older result is final, drop the newer one, because a call accepts no more results after its final result.